"Which fix should we try first?" asks an engineer whose hospital shift-scheduling agent, built on the Claude API, has requests that are swollen with tool-related tokens. Her teammates each favor a different remedy.

Claude Platform has four approaches to this bloat, and each is aimed at a different source of pressure, so the answer depends on where her tokens are going:

- If tool definitions loaded upfront dominate, tool search loads them on demand.
- If chains of calls produce many `tool_result` roundtrips, programmatic tool calling runs them as a single script.
- If she is paying repeatedly for stable definitions, prompt caching cuts that cost, though it leaves the token count in context unchanged.
- If old `tool_result` blocks that no longer matter clog the history, context editing removes them.

She finds that stale roster lookups are the main load, which points to context editing.